**Decision guide: how should your Zoom app create breakout rooms?**

The Zoom plugin (`partner-built/zoom-plugin` in Anthropic's knowledge-work-plugins repository on GitHub) helps Claude plan, build and debug Zoom integrations. The answers below come from the Breakout Rooms reference in its meeting-sdk skill, a guide to the SDK APIs that create, manage and control the smaller groups a host can split participants into.

**Are you building on the Video SDK?** Native breakout rooms do not exist there. The reference warns that the Video SDK uses "Subsessions" instead, and these require manual session management.

**Do you know the groups when you create the meeting?** Pre-assign them through the REST API with `POST /v2/users/{userId}/meetings`. Inside `settings.breakout_room`, set `"enable": true` and supply a `rooms` array in which every object has a `name` and a `participants` list of email addresses:

```json
{
  "topic": "Team Workshop",
  "type": 2,
  "settings": {
    "breakout_room": {
      "enable": true,
      "rooms": [
        {
          "name": "Team Alpha",
          "participants": ["user1@example.com", "user2@example.com"]
        }
      ]
    }
  }
}
```

This route has a limitation. Pre-assigned rooms are not opened automatically, and no REST API exists to auto-open them, so the host has to open them manually when the meeting starts.

**Will a web client create the rooms?** Use `ZoomMtg.BreakoutRoom.createBreakoutRoom` in the Web SDK. The remaining choice concerns naming. When generic labels are enough, give `data` a number: `data: 5` produces five rooms called Room 1, Room 2 and onward. When the labels matter, give `data` an array of objects such as `{ name: 'Engineering' }`, which creates named rooms.